**Q: If converting my output struct to JSON fails in a Rust MCP tool, should I just `unwrap()`?**

The Model Context Protocol weather server example, built on the Rust `rmcp` crate, handles the failure instead. When serializing structured content (the JSON returned alongside a tool's text) goes wrong, it maps the error to an `ErrorData` internal error and returns it as an `Err`:

```rust
let value = serde_json::to_value(structured).map_err(|e| {
    ErrorData::internal_error(format!("failed to serialize structured content: {e}"), None)
})?;
```

`ErrorData::internal_error` takes the message, which embeds the serde error, and `None` as its second argument. The `?` operator then propagates the error from the enclosing function, which returns `Result<CallToolResult, ErrorData>`.